**Where does the `ref` value for `scroll_to` come from in Claude's beta Messages API browser toolset, and how long does it stay usable?**

It comes from an earlier `read_page` or `find` result, both of which return element references such as "ref_7". The `scroll_to` input, `BetaBrowserScrollToInput`, takes a `target` with `type: "ref"` and that string in `ref`, and the action scrolls the referenced element into view:

```json
{ "target": { "type": "ref", "ref": "ref_7" } }
```

Two limits apply to these references. Each one is scoped to the tab that produced it, so it identifies an element in that tab only. References also become stale after navigation or after a major re-render of the page.